`ant auth login` is the second step in clearing an expiry 401 from the `anthropic` Ruby gem (through at least version 2.22.0, which never renews a sign-in). It signs in again and is needed when the first step, renewal with `ant models list`, fails. Should the Claude API still return 401 afterwards, the next thing to check is whether the `ant` CLI and the gem read different folders, a question tied to `XDG_CONFIG_HOME`.